A fintech reporting vendor provisions infrastructure from scripts and wants its Enterprise Frontier Safeguards (EFS) workspace on Claude Platform created the same way. The Admin API supports this. The create-workspace request points two storage fields at the company's bucket and adds a third field only when a customer-managed key is used.

| Field | Java | PHP | C#, Go |
| --- | --- | --- | --- |
| `safeguards_storage` | `safeguardsStorage` | `safeguardsStorage` | `SafeguardsStorage` |
| `transcripts_storage` | `transcriptsStorage` | `transcriptsStorage` | `TranscriptsStorage` |
| `external_key_id` | `externalKeyId` | `externalKeyID` | `ExternalKeyID` |

Both storage fields take the same bucket. Capitalization of the key field deserves a check when porting a script, since Java writes `externalKeyId` and PHP writes `externalKeyID`. The credential used for onboarding calls isn't the right one for this step. If the vendor needs approval of one user profile for its whole application, it creates the workspace in the Claude Console.